**My Google Cloud identity already has `usageAnalytics.list`. That should cover Claude cost reports too, right?**

That permission is the one for `/usage`. On Claude Models on Google Cloud (Anthropic managed), each endpoint of the beta Usage and Cost Analytics API has its own IAM permission: `usageAnalytics.list` for `/usage`, which reports token and request counts, and `costAnalytics.list` for `/cost`, which reports spend in USD. A job that pulls both reports needs both permissions.

The way you connect is shared. Send requests for either endpoint to the organization-level base URL and authenticate with Google Cloud credentials, which take the place of an Admin API key on this platform.